**How do I start the usage-limit wait by hand in Claude Code?**

*New here. I have automatic continue switched off but sometimes I do want it to resume after the reset.*

With automatic continue off, or in cases where Claude Code doesn't start the wait itself, hitting a claude.ai usage limit at your own terminal makes Claude Code open the usage-limit options menu. It does this once per reset window. Choose the row that begins **Wait here, then continue automatically**, and Claude Code waits for the reset and then resumes the task.

Remote Control sessions and agent team teammate sessions work differently: a person at that terminal has to open the menu by running:

```text
/rate-limit-options
```